**Your own CA** is the step of the Helm or Docker Compose certificate setup that you repeat, with a new certificate authority (CA), when setup refuses the CA on a first install of a Claude Enterprise MCP tunnel. The message is `the CA that you supply is not usable`. If the CA can't issue a server certificate for its full 90 days, follow the procedure to replace your own CA, and revoke nothing if that CA is the one in use. For any other cause, add the new CA to the tunnel before you supply it.